A climbing gym's newsletter drafter is a Python script that creates its Claude client with no arguments. The gym is switching from Claude Models on Google Cloud (Anthropic managed) to Claude Models on Google Cloud (Google managed), so these lines must go:

```python
from anthropic import AnthropicGoogleCloud

client = AnthropicGoogleCloud()
```

After installing the package with `pip install -U "anthropic[vertex]"`, put this in their place:

```python
from anthropic import AnthropicVertex

project_id = "MY_PROJECT_ID"
region = "global"

client = AnthropicVertex(project_id=project_id, region=region)
```

The new client receives a project ID and a region at creation. Substitute the gym's own project ID for `MY_PROJECT_ID`. The value `"global"` selects the global endpoint. Messages API calls on the client remain unchanged, apart from IDs of models earlier than Claude 4.6 and any features that the Google managed offering doesn't support.